An IT generalist at a public sector agency gets four questions in one morning: when a Claude project's cost code changed, whether anyone still opens an old project, when the sign-in provider setup was edited, and when a plugin's command-line tool had its limits altered.

The Compliance API activity feed has a type for each. `claude_project_tags_updated` records the tags on a Claude project changing, with a value set or changed for some tag keys or removed for others. `claude_project_viewed` records a project being viewed. `claude_pubsec_identity_configured` records an update to the SAML IdP (identity provider) configuration of a public sector organization. `cli_plugin_exec_policy_updated` records an admin setting or clearing the per-op permission ceiling for a plugin CLI.

```
GET /v1/compliance/activities?activity_types[]=claude_project_tags_updated&activity_types[]=claude_project_viewed&activity_types[]=claude_pubsec_identity_configured&activity_types[]=cli_plugin_exec_policy_updated
```